# Worked example: a Claude Enterprise Owner adopts an existing Cloud KMS key

Priya is an Owner of a Claude Enterprise organization. Her company wants a customer-managed encryption key (CMEK), meaning a key kept in its own Google Cloud KMS, to protect its Claude data.

The cloud team already has a key and asks whether it must make another. It doesn't need to. The team puts the organization label, `anthropic-org-<ORGANIZATION_UUID>` set to `true`, on the existing key, then grants Anthropic's service account access, and sends Priya the key's full resource name.

Priya considers the scope before clicking anything. Claude Enterprise accepts a single key and applies it organization-wide, unlike Claude Platform, where a key attaches to a workspace. Every user would see some features change or switch off. She also couldn't withdraw or replace the key later, and deleting it would leave data beyond Anthropic's ability to recover. A separate organization is the place to try CMEK, so she runs a trial there first.

For the real organization, she follows these steps in claude.ai:

1. Under **Organization settings**, she opens **Data and privacy** and locates **Encryption keys**.
2. She clicks **Add key**, fills in **Display name**, and selects **Google Cloud KMS**.
3. She ticks the checkbox confirming she has read the CMEK documentation and clicks **Continue**.
4. She matches the displayed **Organization label** against the key, pastes the resource name into **Key resource name**, and clicks **Add**.

The check may run up to 30 seconds. **Encryption key configured.** appears rather than **The encryption key couldn't be added.**, so she clicks **Done**. Data written from now on is protected by the key, and she tells users which features changed.